Trail conditions for a hiking app are collected by an agent that browses park websites. It already asks a stronger model for guidance on most runs, and the developer worries that a reminder aimed at the remaining runs would hurt results.

The arrangement is the advisor tool, in beta on the Messages API with header `advisor-tool-2026-03-01`: a fast executor model does the browsing and consults an advisor model. The reminder is the mid-conversation nudge, a user message sent if no call has occurred.

One Anthropic result is close to this case. On a browse workload with a baseline call rate of 86 percent, a nudge at turn 2 raised advisor use at no cost to task performance. It does not extend to every workload: where the first call normally came at turn 7 or later, the same nudge correlated with a 3 to 4 percentage-point drop. Check the agent's first-call turn before adopting it.